**I'd assume the workers who tested Ask Aya were already AI enthusiasts. Is that why the results looked good?**

Not according to Laura Liibbe, Senior Director of Product at the National Domestic Workers Alliance. She said almost half of the beta testers for Ask Aya, the organization's Claude-based tool, arrived "very skeptical of AI." By the end, 50% left more comfortable using Ask Aya than any other chatbot. Liibbe also reported that among participants who expressed low trust in AI, 93% took concrete workplace action after using it. The beta included 35 English- and Spanish-speaking domestic workers.